The five Claude Enterprise rollout decisions are Structure & Identity, Access, Governance, Spend, and Visibility, and they are not independent of one another. Because they depend on each other, changing one setting can cascade across the rest. The Claude Academy course "Deploying Claude Enterprise with Confidence" takes this into account by presenting the decisions in the order in which they depend on each other.